A finance lead at a cleaning-services firm gets a calculated amount of wages owed to a former employee and wants to cut the check the same afternoon.

If the figure came from the wage-hour-qa skill in the employment-legal plugin of Anthropic's claude-for-legal repository, it is supposed to arrive with a warning attached. The skill requires any back-pay amount it produces to carry this tag:

```
[verify — consult wage-and-hour counsel before asserting or paying]
```

Placement is specified too: the tag goes on the line where the number appears. The skill's stated reason is that "the computation is specialist work; the skill is scaffolding, not opinion." The tag covers both asserting the amount and paying it, so the finance lead's next step is to take the figure to wage-and-hour counsel.